# Recipe: a first Claude reply from an Azure app that uses Azure Identity

This recipe is for a Python app with an Azure managed identity that already depends on the Azure Identity client library. It assumes an app registration for the Claude API audience, with client ID `<APP_ID>`, that issues v2.0 tokens.

**1. Create the Anthropic resources.** Workload Identity Federation needs an issuer, a service account and a federation rule. In the Claude Console, open the Workload identity page, click **Connect workload** and choose the **Microsoft Entra** tile. The Admin API accepts identical issuer and rule values.

**2. Switch the token version.** Set **Token issuer** to **v2.0 (login.microsoftonline.com)**. The preselected v1 is meant for tenants whose existing registrations emit v1.0 tokens. After the wizard, raise the issuer's `max_jwt_lifetime_seconds` to `86400`, which managed identities need and which keeps a leaked token exchangeable longer.

**3. Write the token function.** Define `fetch_entra_token()` to return the Entra token string obtained from `DefaultAzureCredential` for the scope `api://<APP_ID>/.default`. This replaces direct calls to Azure's token endpoints, since the library finds the proper one on any Azure platform, including AKS with Entra Workload Identity.

**4. Build the client and send a message.** With that function defined:

```python
import os

import anthropic
from anthropic import WorkloadIdentityCredentials

client = anthropic.Anthropic(
    credentials=WorkloadIdentityCredentials(
        identity_token_provider=fetch_entra_token,
        federation_rule_id=os.environ["ANTHROPIC_FEDERATION_RULE_ID"],
        organization_id=os.environ["ANTHROPIC_ORGANIZATION_ID"],
        service_account_id=os.environ["ANTHROPIC_SERVICE_ACCOUNT_ID"],
        workspace_id=os.environ.get("ANTHROPIC_WORKSPACE_ID"),
    ),
)

message = client.messages.create(
    model="claude-opus-5-6",
    max_tokens=1024,
    messages=[{"role": "user", "content": "Hello from Azure"}],
)
print(next(block.text for block in message.content if block.type == "text"))
```

The rule, organization and service account IDs are read with `os.environ[...]`, so set all three. Only the workspace ID goes through `os.environ.get`.